**Case study: three rubric drafts for a competitor brief in Claude Managed Agents**

A product manager wanted Claude Managed Agents (beta) to produce a competitor brief. She used an outcome: a `user.define_outcome` event with a `description` of the task and a `rubric` that a separate grader applies to each iteration.

**Draft one contradicted the task.** Her description asked for a one-page Markdown brief, while the rubric, borrowed from another project, demanded a slide deck. The `span.outcome_evaluation_end` event returned `failed` and the session went `idle`. That result is reserved for a rubric that fundamentally does not fit the task, and a description at odds with its rubric is the typical example.

**Draft two was too soft.** It fixed the format but relied on lines like "analysis feels thorough". Since the grader judges every criterion on its own, wording of that kind (like "data looks good") makes the loop noisy. An explicit test in the manner of "CSV has a numeric `price` column" gives the grader something to check.

**Draft three was concrete.** She wrote seven criteria, inside the 5-10 range advised for a starter rubric, and spread them over three areas. Format got two (one Markdown file, one heading per competitor), required content got three (pricing, target customer, latest launch), and the quality floor got two (a link for each figure, no empty sections). The verdict was `satisfied`, which is terminal for the outcome and also leaves the session `idle`.

Because `failed` and `satisfied` both lead to `idle`, she relied on the end events to tell the runs apart. Besides `result`, each has a text `explanation` of the verdict, its own `id` and a `processed_at` timestamp, which let her match every verdict to a draft.